**Timeline: the early stages of the privacy-legal cold-start interview**

The cold-start-interview skill configures the privacy-legal plugin from Anthropic's claude-for-legal repository. It records what it learns in a practice profile, a file named CLAUDE.md. The early stages run in this order.

**Stage 1: connectors.** As part of its opening questions, the skill checks for document storage (Google Drive, SharePoint), Slack and scheduled-tasks. The user hears that these are optional: file access is enough for the core features, and anything that lacks a connector drops back to a manual route and does not fail silently.

**Stage 2: first write to the profile.** Once the questions about the user and the connectors are answered, the skill adds `## Who's using this` and `## Available integrations` to CLAUDE.md, directly after `## Who we are`. It also updates `## Outputs` so that the work-product header is conditional on the user's role.

**Stage 3: the business model.** Part 1, titled "What kind of privacy shop is this?" and allotted 2-3 minutes, opens by asking what the company does. The skill calls this the single most important context, since the playbooks of a SaaS vendor, a hardware distributor and a services firm are completely different. A link to the company website, its "about" page, its Wikipedia article or its latest 10-K is an acceptable answer. So is one sentence on what is sold, to whom and how (direct sales, channel, marketplace, subscription).

**Stage 4: the team.** Part 1 closes with headcount, whether there is a data protection officer (DPO) in-house or outside, and who receives escalations. The user names a person or role, such as the GC, the CPO or their boss, or says "I decide myself." That answer tells the plugin when to say "you can handle this" and when to say "loop in" someone.